**Environment networking is `unrestricted`, yet my authenticated call fails**

*The Claude Managed Agents environment can reach anything, so networking is ruled out, right? The key is an `environment_variable` vault credential.*

You've covered one of two layers. The environment's networking decides which requests are allowed, either through `unrestricted` or through the environment's own `allowed_hosts`. The credential's `networking.allowed_hosts` separately decides which requests use the secret. If the credential is `limited` and the target domain isn't listed, the placeholder isn't replaced. Check that block:

```json
"networking": {
  "type": "limited",
  "allowed_hosts": ["api.notion.com"]
}
```

The reverse gap breaks things too: listing a host on the credential doesn't make it reachable. A domain absent from either layer makes the secret-substituted request fail.